**Our researchers spend days reading legal filings for a few key points. Has Anthropic covered this?**

*I've used Claude for plenty of other projects, but never on legal text, and I'd rather follow a known approach than improvise.*

Anthropic's legal summarization use-case guide addresses this job. It covers summarizing legal documents with Claude for two purposes: extracting key information and expediting research. Those purposes match your situation, since your researchers want the important points and want to reach them faster. The guide is one of the in-depth production guides for building common use cases with Claude, a set that also includes ticket routing, customer support agents, content moderation and commerce agents. You can read it at https://platform.claude.com/docs/en/about-claude/use-case-guides/legal-summarization.